A strength-training app wants barbell loads in steps of 5, never below 20, and at least three exercises per workout. Its hand-written schema says `"multipleOf": 5`, `"minimum": 20`, and `"minItems": 3`, and the Claude API refuses it with a 400 error.

Structured outputs make Claude follow a JSON Schema, but numerical constraints such as `minimum`, `maximum`, and `multipleOf` are unsupported. For arrays, the only supported constraint is `minItems` with a value of 0 or 1. This version of the field is accepted:

```json
"loads": {
  "type": "array",
  "minItems": 1,
  "items": { "type": "integer" }
}
```

The app then checks the step size, the floor, and the exercise count itself. A developer who prefers to keep the constraints in the original definition has another route: most SDK helpers can transform a schema that uses unsupported constraints. Some rules and limits differ on Claude 5.5 and earlier models.